**Modeling the response for a confirmation screen**

Luca is adding a "switch off" button to his company's internal dashboard. After an administrator clicks it, he wants to show details about the affected key, and he needs to know what comes back so that he can define a data model.

The Claude API's Disable API Key endpoint (`POST /v1/organizations/api_keys/{api_key_id}/disable`, in beta) returns a `BetaAPIKey` object describing the key. It has eleven fields:

- `type`, which is always `"api_key"`
- `id` and `name`
- `created_at`, `created_by` and `expires_at`
- `key_type`
- `partial_key_hint`
- `principal` and `scope`
- `status`

Luca can fill the confirmation screen from this one response, for instance with `name`, `id` and `status`. His model should allow `null` in four places: `created_by`, `expires_at`, `partial_key_hint` and `principal`.